**TypeScript can't find `approve()` anywhere in `@anthropic-ai/sdk`. Which module exports it, and what ID goes in the Managed Agents confirmation?**

No module does: `approve()` is a function you write, and it either asks a person or applies a rule of your own. Its answer becomes the `result`, `"allow"` or `"deny"`, of a `user.tool_confirmation` event. The `tool_use_id` is the ID of the paused tool-use event, `event.id`:

```typescript
await client.beta.sessions.events.send(session.id, {
  events: [
    {
      type: "user.tool_confirmation",
      tool_use_id: event.id,
      result: (await approve(event)) ? "allow" : "deny",
    },
  ],
});
```

Send this when a Claude Managed Agents tool event has `evaluated_permission` equal to `"ask"`. Resist stubbing the function to always return true, since it must not allow every paused call. When no one is watching the run, have it deny.